**Q: I believe every Zoom OAuth access token lasts an hour, but only some flows give you a refresh token. Can you confirm, and say which?**

Confirmed. The zoom-oauth skill in the Zoom plugin states that access tokens from all four Zoom OAuth flows expire after 1 hour, and renewal splits two ways. The Account flow (Server-to-Server or S2S, `account_credentials`) and the Client flow (chatbot, `client_credentials`) renew by simply requesting a new token. The User flow (`authorization_code`) and the Device flow (`urn:ietf:params:oauth:grant-type:device_code`) use a `refresh_token` instead, which has a 90-day expiry. If the Device flow's refresh token expires, the skill says to restart the device flow from its first step.